**Why old Claude Code plugin versions stay on disk**

Updating or uninstalling a plugin doesn't delete the earlier version's directory right away. It remains for 14 days or more before a background cleanup removes it, and the cleanup passes over a version that it sees in use by a session on that machine. Removing your final plugin pauses the sweep until the next install, because it needs at least one install recorded in `installed_plugins.json`. Claude Code measures the wait from a marker it puts in the old directory, named `.orphaned_at`.